`cv::COLOR_BGR2YUV_I420` is the OpenCV conversion code that the Zoom plugin's "Send Raw Data (Virtual Camera & Microphone)" guide uses to turn a BGR frame into YUV420, also called I420. The guide covers the Zoom Meeting SDK on Windows and lives in the anthropics/knowledge-work-plugins repository. It passes the code to `cv::cvtColor`, which writes the converted image into a second `cv::Mat` before the frame is sent into a meeting:

```cpp
cv::Mat yuv;
cv::cvtColor(bgrFrame, yuv, cv::COLOR_BGR2YUV_I420);
```